**The `limit` query parameter of List Service Accounts**

`limit` is an optional number in the query string of `GET /v1/organizations/service_accounts`, the List Service Accounts endpoint in the Claude API's beta organization API. It sets how many results come back on each page. When it is omitted the value is 20. The smallest allowed value is 1 and the largest is 100.

```
GET /v1/organizations/service_accounts?limit=50
```